**Defining a sandboxed analyst agent as files**

An agent served inside a sandbox by `ant beta:worker run` uses the toolset that this worker provides, `agent_toolset_20260401`. The analyst in the Archil EDGAR demo from anthropics/claude-quickstarts pins it with `tools: [{type: agent_toolset_20260401}]`. That analyst is a Markdown file, `agents/edgar-analyst.md`, with configuration in the frontmatter and a system prompt about the tables in the body text. Its self-hosted environment is described separately in `environments/self-hosted.yaml`. To turn the pair into real resources, you run `ant apply`, review the plan it displays, and approve it.